**Q: What FERPA-related terms come with Claude for Teachers, and do they differ between an individual educator and a district?**

They differ by account type. Anthropic describes Claude for Teachers, its free offering for US K-12 educators and districts, as "Built with FERPA in mind," one of its commitments on protecting student data. Educator accounts include FERPA-aligned terms. District accounts include school- or district-wide K-12 terms and a data privacy agreement. The plan for schools and districts lists the same items as "K-12 terms and student data privacy agreement." Anthropic's wording for educator accounts is specifically "FERPA-aligned terms."